A pest-control dispatch agent built on the Claude API rebuilds each assistant turn from an allowlist before returning tool results. Most jobs run fine, a few turns break, and the logs show no warning from the filter:

```python
kept = [b for b in content if b["type"] in ("thinking", "text", "tool_use")]
```

The list is missing a type. When part of Claude's reasoning is redacted for safety, the API can return a `redacted_thinking` block, which has encrypted data and no text. It must go back like any thinking block. Code that keeps only blocks of type `thinking` drops it silently, and that breaks the turn.

A redacted block isn't the same as the empty `thinking` block that `display: "omitted"` produces, so handling that case doesn't cover it. The dependable fix is to remove the filter and send the response's `content` back unchanged as one assistant message.